Helm reported a failure, and by the time the operator of a ferry-timetable assistant went looking for the reason, there was no log left to read. She had been redeploying an old release of self-hosted Claude Managed Agents on Kubernetes from a single terminal.

The log of a failed migration disappears, so it has to be read while Helm is still waiting. Having missed it, she repeats the server chart's `helm upgrade` in a second terminal, and in the first she runs:

```bash
kubectl -n cma-server logs job/$server-migrate
```

Here `$server` holds the name of the server's Deployment. She checks the number after `binary:` to confirm that she has the right log. It should be the old release's number. If the new release's number appears there, she runs the `kubectl` command again. A log containing `cannot downgrade` means waiting for Helm to fail and restoring a database backup.